# Code sessions and Claude Code's storage in Claude Desktop on 3P

Claude Desktop on third-party (3P) has its own application-data directory, and a full reset deletes that directory together with `~/Claude/`. Code sessions, however, leave data in other places, some of them shared with Claude Code in the terminal. That data remains after a reset unless someone removes it separately.

**Transcripts.** Code session transcripts are written to `~/.claude/projects/`. The folder isn't exclusive to 3P: Claude Code in the terminal and standard Claude Desktop use it too. Deleting it therefore erases their transcripts along with the 3P ones.

**Feedback reports.** From Claude Desktop 20.3155.0 onward, a user can save a report about a Code session by choosing **Send feedback** or entering `/feedback`. Claude Code then builds a zip file in `~/.claude/feedback-bundles/` that contains what the user wrote and the session's transcript, with known API keys and tokens removed. Claude Code doesn't send the report to Anthropic. When the session runs over SSH, the zip file is on the remote host. A reset doesn't delete these reports, although Claude Code's own cleanup can delete older ones. An administrator who wants no such reports sets `disableNonessentialTelemetry` to `true`.

**Credentials.** When a user signs in to a plugin server from Code, or enters a secret plugin setting there, it goes into Claude Code's own credential store. Claude Code in the terminal uses that store as well, and it outlasts the reset.